**Q: Am I right that the token chart in the eval-audit-and-sweep skill counts only output tokens? Leaving out input seems odd to me.**

You're right, and it is deliberate. The eval-audit-and-sweep skill, from Anthropic's "Picking the Right Model" workshop in anthropics/cwc-workshops, has Claude plot pass rate against average output tokens per task, not total tokens. Its reason concerns multi-turn agents: the repeated system prompt dominates the total token count. Plotted against totals, every cell (each model, thinking and effort combination in the sweep) collapses into a narrow band. Input tokens are still recorded during the run and enter the cost calculation, which has its own plot of average agent cost per task.